A freelance developer is building three agents with the Claude Agent SDK: one that drafts plans, one that edits code freely, and one that runs unattended overnight. She started writing a custom approval function for each and wonders whether a single overall switch exists.

Permission modes are that switch. They give global control over how Claude uses tools, and the SDK supports six: `default`, `dontAsk`, `acceptEdits`, `bypassPermissions`, `plan`, and `auto`. Her planner suits `plan`, where Claude explores and plans. The editor suits `acceptEdits`, which approves file edits inside the working directories. The unattended agent suits `dontAsk`, which denies calls that would show a permission prompt, although an installed mod can still approve some of them.

She can set the mode when calling `query()`, through `permission_mode` in Python or `permissionMode` in TypeScript, or change it dynamically during a streaming session.